How much drafting Claude does for a clinic student, and how much the student does alone, depends on a choice the supervisor can record for each practice area. The options are `guide`, `assist` and `teach`, written as `pedagogy_posture` in `~/.claude/plugins/config/claude-for-legal/legal-clinic/guides/<practice-area>.md`. A missing guide file, or one that names no posture, results in `guide` being applied. Reading this setting is the pedagogy check performed by the draft skill in the legal-clinic plugin of Anthropic's claude-for-legal repository.